**We're moving Windows PCs from the standard Claude Desktop package to the offline one. Should I uninstall the old one first?**

Don't remove anything yet. Replacing the standard package with the offline package for Claude Desktop on third-party (3P) starts with finding out what's on the device. In an elevated Windows PowerShell session, list the installed packages and the provisioned ones:

```powershell
Get-AppxPackage -AllUsers -Name Claude
Get-AppxProvisionedPackage -Online | Where-Object DisplayName -eq 'Claude'
```

The first command shows what's installed across users, and the second shows what's provisioned. Your next step depends on the output: how many packages are installed, whether the package is provisioned, and whether its `Version` is older than or the same as your offline `.msix`.